Firefox Control, an MCP (Model Context Protocol) server for Mozilla Firefox listed in the Claude marketplace, provides eight tools to AI assistants. They are `open-browser-tab`, `close-browser-tabs`, `get-list-of-open-tabs`, `get-recent-browser-history`, `get-tab-web-content`, `reorder-browser-tabs`, `group-browser-tabs` and `find-highlight-in-browser-tab`. Before any webpage content is accessed, the user must give explicit consent for each domain through browser-side permissions.